**One chart and two images shipped together**

A change ticket for a Claude Enterprise MCP tunnel might list `tunnel-client` `v0.4.9` as the tunnel client image, `tunnel-gateway` `v1.0.0` as the proxy image, and `tunnel` `3.0.0` as the Helm chart. Those three versions belong to a single set that Anthropic published on December 15, 2026. The ticket can refer to the whole set as release 3.0.0 of the MCP tunnel stack.